A grant-writing consultancy's tracker has a simple rule for Claude project removals: a 404 turns the row green for "gone", and a 403 turns it red for "still there". Spot checks find mistakes in both colors.

For a project in the new projects experience, neither status from Claude's Compliance API settles the question. A 403 can arrive after an earlier call has already deleted the project. That applies to the 403 whose `error.details.error_code` is `organization_compliance_restricted` and to the 403 that carries no error code. In the other direction, the API does not return every such project, so a 404 does not prove that the project or its files are gone.

The tracker needs a third state, such as "unconfirmed", for these responses. The `organization_compliance_restricted` response should not be retried to settle the row.